**The "scripts don't run" notice in SSH and WSL HTML previews**

Above an HTML preview from an SSH or WSL session, the Browser pane in Claude Desktop's Code tab can show a notice saying that scripts don't run. Such previews didn't run scripts before Claude Desktop v4.23118.0, so the first step is to update Desktop and reopen the file. A notice that remains on an up-to-date app calls for restarting Desktop. If it persists after that, scripts may be turned off for the organization, and the administrator is the person to ask. Reopening the file restores a notice that was closed.